Project managers at a translation agency want a red marker beside any glossary lookup that failed. Their assistant may make several lookups in one reply, so the developer has to work out which outcome belongs to which call.

The MCP connector, a beta feature of the Messages API for remote Model Context Protocol (MCP) servers, reports each tool's output in an `mcp_tool_result` block:

```json
{
  "type": "mcp_tool_result",
  "tool_use_id": "mcptoolu_014Q35RayjACSWkSj4X2yov1",
  "is_error": false,
  "content": [{ "type": "text", "text": "Hello" }]
}
```

Pair results with calls through `tool_use_id`, which equals the `id` of the `mcp_tool_use` block that recorded the call. `is_error` decides the red marker. The output sits in the `content` array as `text` blocks. That array can also hold `image` blocks when the request gets images from MCP tools, which requires `mcp-client-2026-11-21` as the only MCP beta header.